**Q: Every medical device trial needs FDA approval plus ethics board approval, right? I want to check before using the clinical-trial-protocol skill.**

Not every one, according to the Section 10.6 guidance in Anthropic's clinical-trial-protocol skill (anthropics/healthcare repository). For device studies under 21 CFR 812, it separates two categories of investigational device exemption (IDE).

Significant Risk (SR) devices are implants, life-support devices, or devices of substantial diagnostic or therapeutic importance. They need a full IDE, with FDA and institutional review board (IRB) approval, investigational labeling, annual FDA reports and safety reports.

Non-Significant Risk (NSR) devices are those that do not meet the SR criteria. They follow an abbreviated IDE with IRB approval only, although the FDA may audit. The skill's protocols are preliminary and are not an FDA or IRB determination.